**A customs filing outlives the summary**

An import broker's assistant submits customs filings that take hours to clear, and its chats grow long in the meantime. The app's storage routine deletes everything that precedes a conversation summary. The developer wonders whether that is safe while a filing is pending.

On the Claude Messages API, a conversation with async tools (tools whose results can arrive in a later message) can compact with the `compact_20260112` edit, known as compaction at a token threshold. It is a different thing from the `compaction` parameter, which is not available with async tools.

Normally, messages that come before a `compaction` block can be dropped. The exception applies when an async call was still running at the block: those messages must stay so that the call can still accept results. They must also stay after the call ends, so a cleared filing is no signal to delete them.